`aws login` credentials, meaning AWS Management Console credentials obtained with that command, became supported for Bedrock in Claude Code 2.0.64, released on December 10, 2025. The change applied to Claude Code's Bedrock integration. The same release also improved the efficiency of token counting on Bedrock.